**If I disable every Anthropic connection in Claude Desktop on third-party (3P) and use Microsoft Foundry, then Anthropic's infrastructure never sees our conversations, correct?**

That isn't correct. With Microsoft Foundry as the inference provider, conversation content reaches Anthropic-operated infrastructure whichever connections you turn off, because the Claude models behind the endpoint run in an Anthropic-operated service. The same holds for the Claude API, Claude Platform on AWS, and Claude Models on Google Cloud (Anthropic managed).

Keys such as `disableEssentialTelemetry` and `disableAutoUpdates` control only the app's own telemetry, update, and non-essential service connections. They don't change how the provider handles conversation content at the endpoint. On Google Cloud's Agent Platform and Amazon Bedrock, that handling is governed by the cloud provider.